Claude Sonnet 5.6 differs from Claude Sonnet 5.5 in that it always thinks. Given `"between_tools"` on the Claude API, it returns a 400 error:

```text
"thinking.type.between_tools" is not supported for this model. Use "thinking.type.adaptive" and to minimize thinking, set "output_config.effort" to "low".
```

Thinking that is always on can add cost and latency. When migrating to Claude Sonnet 5.6, begin with effort at `low` to limit both.